**Page size when listing a Claude Tag Bundle's credentials**

Twenty items per page is the default when the Claude API lists a Claude Tag Bundle's credentials through the beta List Bundle Credentials endpoint. A caller can shrink a page to as little as 1 item or enlarge it to a maximum of 100. The setting that controls this is the optional query parameter `limit`, shown here at its largest value:

```
GET /v1/organizations/claude_tag/bundles/{bundle_id}/credentials?limit=100
```